Hana writes onboarding material for new support engineers. She wants a link on the wiki that opens Claude Code with a detailed troubleshooting prompt already filled in, and her draft prompt runs to about 3,000 characters. She needs to know whether it fits.

It does. Claude Code's deep links use the form `claude-cli://open?q=…`, and version 2.1.85 extended these queries to support up to 5,000 characters. For long pre-filled prompts, Claude Code shows a "scroll to review" warning.

The terminal that the link opens was settled one release earlier. Since Claude Code 2.1.84, `claude-cli://` deep links open in the user's preferred terminal instead of whichever terminal happens to be first in the detection list, so each engineer lands in the terminal they prefer.